A data analyst built a reusable workflow for Claude around a Python script that cleans survey results with pandas. She has been noting the versions it needs in a comment inside the script and wants a proper place to declare them.

Custom skills in Claude have a metadata field for this. In skill.md, the core file of a skill, the `dependencies` field lists the software packages that the skill requires:

```yaml
dependencies: python>=3.8, pandas>=1.5.0
```

Unlike `name` and `description`, which are required, `dependencies` is optional metadata, so a skill made only of written instructions can leave it out. Skills require code execution to be enabled. They are available on the Free, Pro, Max, Ultra, Team, and Enterprise plans, and in beta for Claude Code users and for API users using the code execution tool.